**How to trace the database setup in the `mongodb_on_cma` package**

Anthropic's claude-cookbooks repository includes a package, `managed_agents/mongodb_on_cma`, that supports the cookbook "Fraud Review Agent with MongoDB Atlas and Claude Managed Agents". Four of its modules deal with settings, data, indexes and embeddings. Reading them in the order below gives a picture of the setup work that the notebook imports.

1. **Start with the settings in `config.py`.** This module contains the cookbook's tunables and its index names. It also contains a check of the MongoDB server version, named `supports_rank_fusion`.

2. **Find the data through `seed.py`.** The fixture is plaintext, and this module loads it from `../example_data/mongodb_on_cma/`, a path relative to the package.

3. **Read the Atlas setup in `tools.py`.** MongoDB Atlas setup is handled here. The module seeds the collection and creates two kinds of index, the vector index and the Atlas Search index. Creating them is not the end of the step, because the module then waits until the indexes are queryable and synced. A preflight is part of the same module.

4. **Check the embedding client in `embeddings.py`.** This is a client for both embedding and reranking. It adapts the MongoDB Atlas AI endpoint to the `voyageai` interface, and the stated purpose of the adaptation is to make the cookbook provider-agnostic.

Seeding involves two file names that are easy to confuse. Loading the fixture belongs to `seed.py`, while seeding the collection is listed among the Atlas setup duties of `tools.py`.